Clicking "approve" every few seconds is wearing on a billing analyst who uses Cowork and on a developer who uses Claude Code. Their Claude Enterprise organization has the HIPAA configuration applied, which puts both products' local sessions under its Business Associate Agreement (BAA) with Anthropic.

Three permission modes let Claude act with fewer approvals, and each is treated differently. For the developer, bypass permissions mode in the terminal and the Code tab of Claude Desktop is available unless managed settings turn it off. For the analyst, Cowork's "Automatically approve" mode is off until an Owner turns it on in **Organization settings > Capabilities**. The BAA covers both. Cowork's "Skip all approvals" mode is not available, and no setting enables it. Covered means only that the BAA applies; whether to allow a mode such as bypass permissions is the organization's own decision.